# Worked Example: Tracing Overlap in Two Python Chunkers

In a RAG (Retrieval Augmented Generation) pipeline for Claude on Google Cloud's Vertex AI, documents are split into chunks for retrieval. Overlap means that neighboring chunks share some content, which preserves context and avoids abrupt cutoffs. Two functions apply the idea in different units.

```python
import re

def chunk_by_char(text, chunk_size=150, chunk_overlap=20):
    chunks = []
    start_idx = 0
    while start_idx < len(text):
        end_idx = min(start_idx + chunk_size, len(text))
        chunk_text = text[start_idx:end_idx]
        chunks.append(chunk_text)
        start_idx = (
            end_idx - chunk_overlap if end_idx < len(text) else len(text)
        )
    return chunks

def chunk_by_sentence(text, max_sentences_per_chunk=5, overlap_sentences=1):
    sentences = re.split(r'(?<=[.!?])\s+', text)
    chunks = []
    start_idx = 0
    while start_idx < len(sentences):
        end_idx = min(start_idx + max_sentences_per_chunk, len(sentences))
        current_chunk = sentences[start_idx:end_idx]
        chunks.append(' '.join(current_chunk))
        start_idx += max_sentences_per_chunk - overlap_sentences
        if start_idx < 0:
            start_idx = 0
    return chunks
```

**Characters.** Take a 400-character text and the default arguments. The first slice is `text[0:150]`. Because 150 is below 400, `start_idx` becomes 150 minus 20, and the second slice is `text[130:280]`. The third starts at 260, where `min` caps `end_idx` at 400. Since `end_idx` now equals `len(text)`, `start_idx` is set to `len(text)` and the loop finishes with three chunks.

**Sentences.** Now take a text that the regular expression splits into 12 sentences. Each pass advances `start_idx` by 5 minus 1, or 4. Counting from one, the chunks hold sentences 1 to 5, 5 to 9, and 9 to 12, each joined with spaces. Sentences 5 and 9 appear twice, forming the overlap.

The character version can still end a chunk inside a word, while the sentence version breaks only at whitespace after `.`, `!` or `?`. Sentence-based chunking offers a good middle ground among chunking strategies.